**Q: How can I see what's actually filling my Claude agent's context window? I only have the total token count.**

Walk your `messages` list and group content by type, as the Claude Cookbook's context engineering notebook does in Python. String `content` counts as user/task prompts, `tool_result` blocks as tool results, `text` blocks as agent reasoning, and `tool_use` blocks as tool-call records, measured by running `json.dumps` on their `input`.

```python
import json

buckets = {"prompts": [], "tool results": [], "reasoning": [], "tool calls": []}
for msg in messages:
    content = msg.get("content")
    if isinstance(content, str):
        buckets["prompts"].append(len(content))
    elif isinstance(content, list):
        for block in content:
            bt = block.get("type")
            if bt == "tool_result":
                body = block.get("content", "")
                body = body if isinstance(body, str) else json.dumps(body)
                buckets["tool results"].append(len(body))
            elif bt == "text":
                buckets["reasoning"].append(len(block.get("text", "")))
            elif bt == "tool_use":
                buckets["tool calls"].append(len(json.dumps(block.get("input", {}))))
```

These values are character lengths, not tokens.